`cowork_metrics` carries a user's Cowork activity in rows from the Claude API's beta List User Activity endpoint (`GET /v1/organizations/analytics/users`), available on a Claude Enterprise plan with a `read:analytics` key. Its seventeen fields in the example response are `action_count`, `artifacts_created_count`, `connectors_used_count`, `dispatch_turn_count`, `distinct_connectors_used_count`, `distinct_plugins_used_count`, `distinct_session_count`, `distinct_skills_used_count`, `edit_tool_count`, `file_edit_count`, `message_count`, `multi_edit_tool_count`, `notebook_edit_tool_count`, `plugins_used_count`, `sessions_with_file_edits_count`, `skills_used_count` and `write_tool_count`.